An async tool loop on Claude Platform is a program that calls the Messages API directly and manages tool calls whose work continues in the background. It has four jobs. It starts a slow tool without blocking the conversation, and it answers Claude's wait calls, which are calls to the `wait` tool. It also sends late results, meaning the final results of background calls, and it ends each call that it stops. The loop requires a model that supports async tools.